**Q: I learn best from examples. What would a Tier 1, Tier 2 or Tier 3 MCP SDK actually look like in numbers?**

The Model Context Protocol (MCP) proposal SEP-1730, created on 2025-10-29 to define SDK tiers, gave three sample SDKs in its requirements matrix:

| | SDK A | SDK B | SDK C |
| - | - | - | - |
| Conformance tests | 85% | 60% | 100% |
| GitHub support stats | 10 days | 100 days | 5 days |
| Documentation (self-reported) | Good | Minimal | Good |
| Computed tier | Tier 2 | Tier 3 | Tier 1 |

SDK C, with full conformance, 5 days and good documentation, earned Tier 1. SDK A also had good documentation, but it came out as Tier 2 with 85% and 10 days. SDK B landed in Tier 3. The proposal is Final and preserved as a historical record.